**My worker streams from Claude with `stream: true` and has a ten-second time budget. How do I cut the stream off early in TypeScript?**

The Anthropic TypeScript SDK offers two ways to cancel a stream created with `client.messages.create({ ..., stream: true })`: `break` out of the `for await` loop, or call `stream.controller.abort()`. This example uses `break`:

```typescript
const client = new Anthropic();
const deadline = Date.now() + 10_000;

const stream = await client.messages.create({
  max_tokens: 1024,
  messages: [{ role: "user", content: "Tell me a long story" }],
  model: "claude-opus-5-6",
  stream: true
});
for await (const messageStreamEvent of stream) {
  if (Date.now() > deadline) break;
  console.log(messageStreamEvent.type);
}
```

The `break` check runs only when an event arrives. If the decision comes from code outside the loop, such as a timer callback, call `stream.controller.abort()` there.